Sometimes the host for an SSH session comes from a tool of your own rather than from a fixed name. Claude Desktop supports this by running a command locally and using its printed output as the host. The command runs at two moments: when the connection is created, and when another machine is created for that connection. To get such a connection into Desktop's environment selector, add an entry to the `sshHostCommands` setting. It works with a Claude account sign-in, from Desktop v3.6556.0 on macOS and Linux and from v4.16336.0 on Windows.